I read Claude's server-sent events directly, with no SDK. If the joined tool-input fragments parse as JSON, can I call the tool?

Not yet. For a tool with `eager_input_streaming: true`, the Claude API has not validated the input, so a raw SSE or cURL client needs two steps: run a strict `JSON.parse` on the accumulated fragments, then validate the result against the tool's schema.

Hand-written loops on top of an SDK carry the same duty. In TypeScript, check each `tool_use` block yourself:

```typescript
const result = schema.safeParse(block.input)
```

In Python, use a pydantic model or explicit type checks. Whichever client you have, treat a validation failure exactly as you would invalid JSON: don't run the tool, and return the raw text to Claude as an error result so that it can retry.